**Q: My understanding is that I still have to cite-check everything in the outline myself, starting with the cites tagged "verify." Correct?**

Correct. The cite-check notice in outlines from the `/deposition-prep` skill (litigation-legal plugin, Anthropic's claude-for-legal repository) warns that the rule citations and case law were generated by an AI model. That covers FRCP 30, state equivalents, local rules and standing orders. Each must be verified against Westlaw, CourtListener or your research platform, confirming currency and scope, before use at the deposition. Source tags such as `[Westlaw]` or `[web search — verify]` show where each cite came from. Cites with a `verify` tag carry higher fabrication risk, which is why they should be checked first.